**Decision guide: archive or delete a Managed Agents environment (PHP SDK)**

Sessions in Claude Managed Agents are created with an `environmentID`, so each session references an environment. When an environment is no longer wanted, the Claude PHP SDK offers two ways to retire it, and the choice depends on whether sessions still point at it.

| Situation | Action | Result or condition |
|---|---|---|
| Sessions that use the environment should keep going | `archive` | The environment becomes read-only and existing sessions continue |
| The environment should be removed and no session references it | `delete` | Possible only when no sessions reference it |

Before choosing, look at what exists. `$client->beta->environments->list()` returns the environments, and `$client->beta->environments->retrieve($environment->id)` fetches a single one by its ID.

```php
$environments = $client->beta->environments->list();
$env = $client->beta->environments->retrieve($environment->id);

// Option A: read-only, existing sessions continue
$client->beta->environments->archive($environment->id);

// Option B: only if no sessions reference it
$client->beta->environments->delete($environment->id);
```

Consider a team that has replaced its development environment while two long jobs still run in the old one. Deleting is unavailable to this team, because those sessions reference the environment. Archiving suits the case, since it freezes the environment and lets both jobs carry on.

A different team created an environment by mistake and never started a session in it. Nothing references it, so `delete` is the direct choice.

Sessions have a delete call of their own, separate from the environment methods. It takes the session ID:

```php
$client->beta->sessions->delete($session->id);
```